To reduce the set of JWTs that can authenticate as your app in the Claude Platform OAuth beta, narrow the app's subject pattern and claim conditions. `auth.claude.com` will take every JWT from your identity provider that satisfies them, so loose settings admit more JWTs. The pattern, if one is set, is compared with the claim that identifies your back end. In a client assertion, that claim is `sub`.